In a drag-and-drop workflow builder, a real-estate agency's part-time developer adds an HTTP step to fetch Claude security control results. The URL is filled in, the key is pasted into `x-api-key`, and the step fails with a 400.

One header is missing. The Security posture endpoint of Claude Platform's Compliance API requires `anthropic-version`, and a request that leaves it out returns 400. The HTTP step should mirror this request, which sends the value `2026-10-21`:

```bash
curl --fail-with-body -sS \
  "https://api.anthropic.com/v1/compliance/organizations/{organization_id}/security_posture" \
  -H "x-api-key: $ANTHROPIC_COMPLIANCE_ACCESS_KEY" \
  -H "anthropic-version: 2026-10-21"
```

Here `{organization_id}` stands for the linked organization's `uuid`, and the key is a Compliance Access Key. If the 400 persists after the header is added, the query string is the next place to look, because this endpoint also returns 400 for a request with any query parameter.